**Where connect time goes when sessions churn**

Whether a handshake counts toward call latency in an MCP Inspector `--load-churn` run depends on the timing mode. With `--load-open-loop`, the clock for a call begins at its scheduled start, which means the time spent connecting is part of that call. Otherwise connecting is kept out of the latency figures. The session figures are reported on their own: `opened`, `failed`, `closeFailed`, handshake-inclusive `connectMs` and connect `errorMessages`, all inside the summary's `churn` block.